Ingrid's manager asks whether yesterday's switch away from Standard and Premium seats went cleanly. Her own login works, but she wants better evidence than that before she answers.

After the Claude Enterprise seat migration, admins should verify four things:

1. **Seat counts:** in Organization settings → Billing, confirm that the number of Claude Enterprise seats matches expectations.
2. **User assignments:** in Organization settings → Members, spot-check that users are assigned the Claude Enterprise seat.
3. **Budget caps:** in Organization settings → Usage, verify org-level and individual spend caps.
4. **SCIM mappings:** if the organization uses SCIM with group mappings enabled, confirm that group assignments reference the new seat type.

The fourth check applies only when SCIM, which syncs users from an identity provider, runs with group mappings. Otherwise Ingrid can report back after the first three.